**Changing an OpenTelemetry destination's workspace list one entry at a time**

An organization that has registered an OpenTelemetry destination through the Claude beta API can edit that destination's workspace list one workspace per request. Sending `POST` with the workspace's ID at the end of the path adds it; sending `DELETE` to that identical path removes it:

```
/v1/organizations/telemetry_destinations/{destination_id}/workspaces/{workspace_id}
```

To see the result, drop the final segment and call `GET /v1/organizations/telemetry_destinations/{destination_id}/workspaces`. The most recently added entry comes first in the response. That read is the List Telemetry Destination Workspaces endpoint.